**I want to retire an old Claude Managed Agents environment. Sessions still use it, but I figured I could delete it anyway. Archive is basically the same thing, right?**

They differ, and deletion isn't open to you yet. A Managed Agents environment can be deleted only if no sessions reference it. Archiving makes the environment read-only while the existing sessions continue, which fits your situation. In the Claude PHP SDK both are beta methods that take the environment ID:

```php
// Read-only; existing sessions continue
$client->beta->environments->archive($environment->id);

// Only if no sessions reference it
$client->beta->environments->delete($environment->id);
```

Choose `archive` while sessions still depend on the environment. Save `delete` for an environment that no session refers to.